Filtering and grouping usage and cost reports by parent organization reached the Anthropic CLI (`ant`) on 2026-11-09, in version 2.8.0. An earlier change to reporting came on 2026-10-23, when reports by dimension were introduced and the older usage and cost reports received a legacy label. That earlier release, which also brought message thread support, was version 2.2.0.